**NetSuite in the report-builder skill**

NetSuite is one of the accounting ledgers that the report-builder skill in Anthropic's Small Business plugin (GitHub repository anthropics/knowledge-work-plugins) can read. The skill describes it as common at the larger end of the small-business segment. It draws the same metric families from NetSuite that it draws from QuickBooks, such as revenue, expenses, receivables and payables aging, and cash position, using two tools:

```
ns_runReport
ns_runCustomSuiteQL
```

NetSuite also supplies item-level COGS (cost of goods sold) and inventory valuation.